**Q: Do I have to throw away a whole Claude Opus 5.6 session after an invalid thinking signature error, or can it be rescued?**

It can be rescued. As a one-time recovery from the 400 `Invalid signature in thinking block`, strip the thinking block that the error names, along with every thinking block after it, and retry. Text and tool calls stay in place.

Strip more in two cases: if the history holds `role: "system"` messages, or has two same-role messages in a row, remove every thinking block.

The alternative is `prefix_mismatch_behavior: "drop_block"`. It works only with thinking on, so it can't be combined with Claude Sonnet 5.5's `between_tools` setting. After recovering, keep the transcript append-only, because editing history is what causes the error.